Teachers build quizzes in an app where Claude calls a tool whose input is the entire quiz. Sometimes the input has the wrong shape, and teachers also want to watch questions appear one by one.

Each wish maps to a Messages API feature. Strict tool use makes Claude's tool inputs follow the tool's JSON Schema, which settles the shape. Fine-grained tool streaming sends a tool's input to your client as Claude writes it, without the server first buffering it and checking the JSON, which allows the live preview.

Combining the two comes with a caveat. On models later than Claude 5.5, a strict tool's input can arrive in larger parts or all at once. The preview for a strict quiz tool on those models therefore has to cope with a big chunk, or the whole quiz, landing in one go.